The Claude Code routine fire endpoint, which starts a saved routine over HTTP, belongs to the Claude Code product surface and differs from the Claude Platform APIs in several ways. It has no SDK support, while the Platform APIs are available in all client SDKs. Its usage is billed as Claude Code subscription usage on claude.ai instead of Claude Platform usage. Its path namespace is `/v1/claude_code/...`, compared with `/v1/...` for the Platform. Finally, it is experimental, whereas the Platform APIs are stable or standard beta.